**Add marketplace in Claude Desktop for Claude for Government**

**Add marketplace** adds a plugin marketplace, which is a catalog of plugins from other sources, to Claude Desktop. The path is **Plugins**, then **Add > Add marketplace**, and Claude for Government users can take it only if their administrators allow adding marketplaces. Adding one does not guarantee that it downloads. Whether it can be downloaded depends on the agency's network and on the settings that administrators choose.